**Third-party inference and Claude for Google Workspace**

Claude for Google Workspace, the sidebar for Google Docs, Sheets, and Slides, does not support third-party inference in this beta. That rules out Amazon Bedrock, Google Cloud Vertex AI, Azure AI Foundry, and LLM gateways. The extension requires signing in with a Claude account. Claude for Microsoft 365 does support these platforms, while the Google Workspace extension does not yet.